When asked how he wanted his reports, a hardware store owner had no strong view and left the choice to whichever format suits each job. Now he requests a promotion plan for the month and is curious what will show up.

In Anthropic's Small Business plugin, one value for the stored output preference is "Best for skill". The content-strategy skill, which produces a 30-day brief of what to push, hold and offer, tells Claude to use the visual artifact when that value is set. The visual artifact is an HTML page in the house style that leads with what to promote.

The skill gives its reason directly: "this output is a decision page, not prose." The store owner's brief therefore comes as that HTML page, the same format the skill uses by default.